**An old tutorial says `claude mcp add` walks you through setup step by step. Is that wizard still the recommended way to add MCP servers in Claude Code?**

The tutorial describes a feature that was later deprecated. Claude Code 0.2.32 (April 2, 2025) added an interactive MCP setup wizard: running this command added MCP (Model Context Protocol) servers through a step-by-step interface.

```
claude mcp add
```

In version 0.2.108 (May 13, 2025), the MCP wizard interface was deprecated in favor of other MCP commands, so don't plan around the guided flow. Two other MCP commands had arrived in version 0.2.36 (April 2, 2025): `claude mcp add-json <n> <json>` for adding servers as JSON strings, and `claude mcp add-from-claude-desktop` for importing them from Claude Desktop.